**`disableBrowserExternalNavigation` compared with `browserExternalPageTools`**

`disableBrowserExternalNavigation` is the managed setting that blocks external sites in the Claude desktop app's Browser pane for people and Claude alike; it takes effect with the Boolean `true`. `browserExternalPageTools` is narrower: it keeps Claude's tools off external pages and leaves people able to open those sites. Use the first key in place of the second when the block should cover everyone. The desktop app reads both keys, and the Claude Code terminal CLI ignores them.